**Adding headers to every request**

Sofia, a platform engineer at a travel booking firm, wants all of her organization's Claude Code requests to carry extra HTTP headers, and she needs to predict which ones will make developers confirm something.

She can deliver `ANTHROPIC_CUSTOM_HEADERS` through server-managed settings, available on Claude for Teams and Claude for Enterprise. Whether the security approval dialog appears, in sessions where Claude Code asks for approval, depends on the headers in the value. Headers that only tag requests, like `Accept-Language`, apply without it. Approval is required for a line naming a credential, an org or tenant selector, a routing or host override, or an API-behavior header. Examples are `Authorization`, `X-Api-Key`, `Host`, `anthropic-beta` and the `X-Amzn-Bedrock-*` headers.

Older clients differ: before Claude Code v2.1.251, any `ANTHROPIC_CUSTOM_HEADERS` value applied with no approval.